Zoom Team Chat webhook signature verification, as described in the Zoom plugin's webhook guide, checks the `x-zm-signature` header against a value the server computes itself. The server takes the signature and `x-zm-request-timestamp` from the headers, then builds a message in this form:

```
v0:{timestamp}:{JSON body}
```

It computes the HMAC-SHA256 hex digest of that message with the secret token. The request is accepted only if the header signature equals `v0=` followed by the digest, and rejected on a mismatch.